**On-call log: the morning catch-up**

*An example entry from a team that uses organization webhooks (beta, Claude API), where Anthropic sends events to a registered endpoint.*

**09:00, endpoint.** The endpoint's `state` is `enabled`. We look at this on every catch-up, before the resources, because Anthropic sends no notice when it disables an endpoint, skips an event for a disabled one, or drops an event.

**09:05, encryption keys.** I listed our customer-managed encryption keys and validated each one. Both returned `success`, and we received no event for either key. Under those conditions no more checks are needed unless Messages API requests fail, and none are failing.

**09:15, customer-owned storage.** I listed our buckets and read the status of each bucket that Anthropic's daily check covers.

* Bucket A shows `status.healthy` as `true` and was checked yesterday, so it needs nothing.
* Bucket B shows `status.healthy` as `false`. I started the steps for responding to a storage event, beginning with telling our Anthropic account team at once.
* Bucket C has a `status.last_checked_at` that is 3 days old. Anything more than 2 days old goes to the account team, so I reported it.

**09:40, user profiles.** Our endpoint lists `user_profile.enforcement_action_opened` and `user_profile.enforcement_action_resolved`, which cover restrictions and bans on user profiles. Anthropic doesn't send those two events, so their absence tells us nothing. I listed profiles by enforcement status instead. The profile that a colleague asked about is in none of the lists, which means that it has no open enforcement action.